**Which fields change on Anthropic's vendor-link application for governments and universities? A side-by-side would help.**

Three types of applicant for zero data retention or Enterprise Frontier Safeguards (EFS, in beta) give different details:

- **Public body:** add a government web page that names you. You can skip the finance figure, majority owner, and registration details.
- **Private university:** add an accreditation ID. You can skip the registration number.
- **Public university:** add both the accreditation ID and the government web page. You can skip the finance figure, majority owner, and registration number.

Registration details are still required from a separate legal entity and from a government-owned or controlled lab, enterprise, or fund. If the Verification Portal asks a government agency for a business check, ask your account team or Anthropic support before starting it.